`minItems` is an argument of the Anthropic PHP SDK's `#[Constrained]` attribute that sets a minimum number of elements for an array property in a structured output class. It counts as an API-enforced constraint, meaning one that is sent in the JSON schema for Claude's response, but only for two values: 0 and 1. This property uses the value 1:

```php
#[Constrained(itemClass: Address::class, minItems: 1)]
public array $addresses;
```